The Cerebrium Skills plugin in the Claude marketplace is made up of two components, shown on its listing under the heading "What's included". The first is Cerebrium Docs, which connects to cerebrium.ai. The second is a skill named `cerebrium`, written in lowercase, whose description says to use it for any Cerebrium task.